**`command`-source plugin, link mode, Claude Code. There's an entry for it in the plugin cache. So is it running from a copy?**

It isn't. A `command` source is one where a command prints a directory for the plugin, and in link mode Claude Code loads that printed directory in place. The cache entry you noticed holds links, and the plugin's files are reached through them.

This differs from how most marketplace plugins behave. An ordinary marketplace plugin gets copied into `cache/<marketplace>/<plugin>/<version>/` under the plugins root (`~/.claude/plugins` by default) at install, and Claude Code loads that copy. Link mode for `command`-source plugins is one of the exceptions to that copying rule.